**I heard Anthropic is working with the Goldman Sachs small business program on AI courses. Did I get that right?**

You did. Alongside its fall release of Claude for Small Business, Anthropic announced a partnership with Goldman Sachs 10,000 Small Businesses, and said the two were creating a new learning series on applied AI for small businesses. Anthropic described the program as the widely recognized leader in practical education for small business owners. It also said the program has helped more than 19,000 entrepreneurs across the United States grow their businesses and create jobs.